Grace manages laptops for a consultancy whose staff also hold accounts with clients. She wants Claude Desktop to keep the firm's settings, including its approved SSH hosts (`sshHostAllowlist`), whichever account someone tries to sign in with.

After reading Claude Desktop's guidance "Keep a device on its managed profile", she deploys a machine-scoped Claude Desktop profile:

1. She sets `forceLoginOrgUUID` to her Claude organization's ID, so that users can't move the device to another organization's admin console configuration by signing in.
2. She puts the firm's inference provider keys or bootstrap keys in the same profile, or configures the inference provider in the admin console.

The second step matters because, with this profile, the app stops reading the configuration that users applied themselves, including its inference provider and its other settings. Without a managed profile governing the device's configuration, the user chooses which configuration the app uses.